**`thinking`, `effort` and `max_thinking_tokens` (Claude Agent SDK for Python)**

`thinking` is the `ClaudeAgentOptions` field that controls extended thinking behavior, and its type is `ThinkingConfig | None`. It replaces `max_thinking_tokens`, a deprecated `int | None` field for the maximum tokens in thinking blocks, and it takes precedence over that field. `effort`, typed `EffortLevel | None`, sets the effort level for thinking depth. All three default to `None`.

```python
from claude_agent_sdk import ClaudeAgentOptions

options = ClaudeAgentOptions(
    thinking=thinking_config,  # a ThinkingConfig
    effort=effort_level,       # an EffortLevel
)
```